A podcast hosting company wants Claude to rename and organize episode files by asking for shell commands that the company's own server runs. The developer's first question is which version string to send and whether a special opt-in header is needed.

On the Claude API, this job belongs to the bash tool, a client tool: Claude names a command and the application executes it. Its current version is `bash_20250124`, which needs no beta header. All models from Claude Sonnet 3.7 (now retired) onward accept it, and that range covers every current Claude model. New integrations should use this version. In the Python SDK:

```python
client = anthropic.Anthropic()

response = client.messages.create(
    model="claude-opus-5-6",
    max_tokens=1024,
    tools=[{"type": "bash_20250124", "name": "bash"}],
    messages=[
        {"role": "user", "content": "List the files in the current directory."}
    ],
)
```